**A short glossary of advanced legal summarization with Claude**

**Retrieval-augmented generation (RAG).** The usual method for searching a collection of documents with a large language model.

**Summary indexed documents.** An advanced variety of RAG. Set beside traditional RAG methods, it uses less context and offers a more efficient way to rank documents for retrieval. Its purpose is exploring a big collection and pulling the relevant items from it.

**Fine-tuning.** Retraining Claude on a custom dataset so that the model's weights and parameters change. In legal work, the result is a model better adapted to a particular domain and better at summarizing to the standards its developer sets. At present, Claude can be fine-tuned through Amazon Bedrock and nowhere else. This term should not be confused with the previous one: summary indexed documents addresses finding material in a collection, while fine-tuning addresses how well Claude writes summaries for one use case.

**Curated dataset.** The training material for fine-tuning. It grows out of cases in which Claude produced an inadequate summary. For each case, the dataset holds the original legal document together with a corrected summary, and that pairing teaches Claude the behavior the team wants.

**Corrected summary.** The repaired version of a summary that fell short. A merger agreement whose summary was rewritten by a reviewer enters the dataset as the agreement plus the rewrite.

**Citations recipe.** A Claude Cookbook resource with guidance on ensuring that information is accurate and explainable. It is published at https://platform.claude.com/cookbook/misc-using-citations.